# Error handling in the Claude API Rust SDK

A call such as `client.messages().create(params).await` in the `anthropic` crate returns either a message or an `anthropic::CallError`. The SDK performs its own retries on failed requests, which leaves application code to decide what to do with errors that come back.

`CallError` is an enum, and its variant is the first thing to inspect. `CallError::Api` wraps an error from the API, and `CallError::Timeout` signals a timeout. An API error also has a `kind()` method returning an `ApiErrorKind`, such as `ApiErrorKind::RateLimit`. Branch on the variant and the kind. The message text is fine to print, but it should never drive control flow.

```rust
use anthropic::{ApiErrorKind, CallError};

match client.messages().create(params).await {
    Ok(message) => println!("{}", message.text()),
    Err(CallError::Api(error)) if error.kind() == ApiErrorKind::RateLimit => {
        eprintln!("Rate limited: {error}");
    }
    Err(CallError::Timeout(error)) => eprintln!("Timed out: {error}"),
    Err(error) => return Err(error.into()),
}
```

The guard on the second arm narrows API errors to rate limits. Any other API error falls through to the final arm, which converts it with `into()` and returns it to the caller.

Some programs need to recognise one particular failure. For that, an API error offers `error_code()`. Its result is an `Option`, so the comparison wraps the expected code in `Some`:

```rust
error.error_code() == Some(&anthropic::error::ErrorCode::EnforcedSpendLimitReached)
```

That expression can serve as the guard on a `CallError::Api(error)` arm in the same way the `kind()` check does.